How much has to be rebuilt? The owner of a restaurant-supply marketplace asks this after hearing that the catalog agent's commands will move from Anthropic's containers to in-house machines. She fears losing the prompt work, the connected tool servers, and the agent's saved notes.

The move is a switch from a cloud environment to a self-hosted sandbox in Claude Managed Agents (beta), and five things survive it:

* the agent definition
* the credentials that the application uses, whether an API key, AWS credentials, or Google Cloud credentials
* skills
* MCP servers
* memory stores

The last item has an exception. On Claude Platform on AWS and Claude Models on Google Cloud (Anthropic managed), memory stores don't carry over, because only cloud environment sessions can use them. Some cloud features are lost on any switch, among them `file` and `github_repository` session resources and repository skill discovery.